**Q: Teardown of my road trip planner left some entries in `claude-lock.json`, including the planner's. My understanding is that I can just run the script a second time. Correct?**

Correct. In the road trip planner quickstart for Claude Managed Agents, `./agents/teardown.sh` is safe to re-run. `claude-lock.json` is the lockfile holding the app's resource IDs, and during teardown an entry stays in it only while that resource's archive keeps failing. The planner's entry has one more reason to remain: if a session will not archive, teardown keeps the planner's entry too, because listing by the planner's ID is how the next run finds that session.